Some interactions are sensitive and must stay between one human and AI, even on teams that work in public by default. For those cases, Anthropic's article "Building effective human-agent teams" points to tools in which Claude reaches private information through a person's own MCP connectors while the conversation and anything shared stay private. The options it lists are the Claude.ai and Claude Cowork applications, or a direct message to @Claude with Claude Tag.